**Q: Can I get user profiles back alphabetically in the Ruby SDK, or do I have to sort them myself?**

You can ask for them sorted. Anthropic Ruby SDK 1.68.0 (2026-09-01) added sorting of the user profile list by name, requested with `order_by=name`. User profiles also gained the `external_user_onboarded_at` field in that release.

If you do organization administration from Ruby, 1.68.0 brought two other additions worth knowing about. It added support for organization compliance settings in the Admin API, and it added pagination on the endpoints that list organization rate limits. All four changes are reasons to move to 1.68.0 or later if you are on an earlier version.